The Fast Decision Tree in the Meeting SDK 5-Minute Preflight Runbook, part of the partner-built Zoom plugin in Anthropic's knowledge-work-plugins repository, maps symptoms to likely places to look. Its entry for a black or blank UI names three checks: CSS and z-index, a mismatch in integration mode (Web Client View versus Web Component View), and the hygiene of fields in the join payload.